**Approval comes before the draft**

If research on a cease-and-desist recipient shows, for example, that it is a customer or a bigger counterparty, or that the matter involves a patent or could attract press, the named approver may have to sign off before a letter is written. The deciding factor is whether the finding appears on the practice profile's automatic-escalation list. When it does, the `/ip-legal:cease-desist` skill in Anthropic's claude-for-legal repository routes the matter to that approver and holds the draft until approval arrives.